During a gradual rollout, an application may send requests to an old model and a new one side by side. If the pair is Claude Mythos 5.1 and Claude Mythos 5.2, both streams draw on a single combined rate limit, which also includes Claude Mythos 5. If the pair is Claude Fable 5.1 and Claude Fable 5.2, the streams are counted separately: the older model shares its limit with Claude Fable 5, and Claude Fable 5.2 has an independent rate limit.